**Producing a quick list of a Bundle's attachments**

For a fast look at which kinds of Slack objects a Claude Tag Bundle (a named set of access such as connectors and repositories) is attached to, loop over its targets in Python. Further pages load automatically during iteration.

```python
client = anthropic.Anthropic()
bundle_id = "capp_011CZkZjLP1cWxj5EtMmdgbq"

for target in client.beta.organization.claude_tag.bundles.targets.list(bundle_id):
    print(f"{target.id}: {target.type}")
```

The method is `bundles.targets.list`. It needs an Enterprise Admin API key with `read:claude_tag`. The Claude Tag API is in beta, Claude Enterprise only, and some of Claude's access isn't visible in targets.